The comps-analysis skill in Anthropic's anthropics/financial-services repository points to an example workbook, `examples/comps_example.xlsx`, and explains how Claude should use it and other example files. They are for understanding structural hierarchy (how sections flow), the level of rigor expected (statistical depth, documentation standards) and principles such as clear headers, transparent formulas and audit trails. The skill tells Claude not to reproduce their format or metrics exactly, not to copy layout without considering context and not to apply one visual style regardless of audience.